A homework helper passes along a short remark, "your last answer was blocked," whenever a safety classifier stops Claude Opus 5.6 and the chat continues. In one transcript, the model then told a student that the block looked like an error.

Claude Opus 5.6 might call a refusal a mistake when it's told about one, and users are left unsure whether the refusal was correct. Anthropic's sample note, sent in a `user` message after the stopped response, reduces such remarks:

```text
Your response above was stopped by a safety classifier — this is not a tool or API error. The rest of it was withheld, and tool calls in it that had not finished did not run. Do not produce that content again, even reworded. Assume the stop was right. Tell the person that an automated safety check stopped the response and don't guess why it happened.
```

In Anthropic's testing, the model argued less often with this note, though it was also more likely to leave other parts of the stopped request unfinished.